**Timeline: what runs when in a production Java service on Claude Managed Agents**

Work on Claude Managed Agents (beta, reached through `client.beta()` in the Anthropic Java SDK) happens at three separate moments. Consider a service that reviews pull requests.

**At authoring time.** An engineer writes definition files for the reviewing agent and for its environment and commits them to version control. The model, the system prompt and the tools are decided here, since those three settings are properties of the agent object.

**At setup time.** The Anthropic CLI command `ant apply` syncs the committed files to the platform, which is the recommended route for provisioning agents and environments alike. Creating and updating these resources is called the control plane, and the `ant` CLI is meant to own it. A team that must provision programmatically calls `client.beta().agents().create()` instead, and in production that call sits in setup code. Whichever route is taken, this stage finishes before the first session starts, because a session has to name an agent that already exists. The stage ends with the agent ID stored where the service can read it.

**At request time.** A pull request arrives. The Java code reads the stored ID and passes it to `client.beta().sessions().create`. Handling sessions with that ID is the data plane, and it is the application's job. The next pull request repeats the step with the identical ID, and so does the thousandth, because agents are persistent and are created once.

One call is missing from the third stage on purpose: `client.beta().agents().create` does not belong in the request path.